A help desk ticket lands with Amara, who administers desktops at an engineering consultancy. An employee installed an add-on from the company's own catalog and got a prompt asking whether to continue, which had never happened with company add-ons before.

In Claude Desktop on third-party (3P), an organization's plugins install and turn on without that question. Version 20.10192.0 or later has one exception. If the page of a plugin from the organization's marketplace says **Only adds instructions for Claude**, but the files that Claude Desktop then downloads can do more, such as run code, Claude Desktop asks before it installs the plugin.

Amara can compare the plugin's page with its files. A page that promises only instructions, paired with files that can run code, explains the prompt that the employee saw.